Priya runs platform engineering at a logistics company. Her team keeps a shared spreadsheet of every secret that Claude Code sessions can send to outside services, and people forget to update it. She wants the history to come from the system instead.

The Compliance API activity feed, `GET /v1/compliance/activities`, records the full lifecycle of Claude Code agent proxy credentials, the stored secrets the proxy injects into outbound requests. Four activity types cover it: `ccr_agent_proxy_credential_created`, `ccr_agent_proxy_credential_deleted`, `ccr_agent_proxy_credential_rotated` and `ccr_agent_proxy_credential_updated`. Priya requests them together:

```
GET /v1/compliance/activities?activity_types[]=ccr_agent_proxy_credential_created&activity_types[]=ccr_agent_proxy_credential_deleted&activity_types[]=ccr_agent_proxy_credential_rotated&activity_types[]=ccr_agent_proxy_credential_updated
```

The `activity_types[]` filter cannot be combined with `exclude_activity_types[]`. A page can hold fewer than `limit` activities while `has_more` is `true`, so her script keeps paging until `has_more` is `false`.